# How to track down a missing project document with the Claude Compliance API

A project document in the Compliance API is a text document attached to a project, with an ID of the form `claude_proj_doc_...`. It is a different kind of object from a project file, and the steps here cover documents only.

**1. Recognize the error.** When the document ID does not exist or the document has been deleted, the API responds with 404 and the type `not_found_error`. Reading the document's content or its metadata produces `No project document found with the provided id.` Sending `DELETE /v1/compliance/apps/projects/documents/{document_id}` produces the longer `No project document found with the provided id, or it has already been deleted.`

**2. List what the project holds now.** Request the current attachments of the project the document belonged to:

```text
GET /v1/compliance/apps/projects/{project_id}/attachments
```

**3. Look for the document in the result.** A document that does not appear among the current attachments was deleted.

**4. Fall back to the activity record if metadata is all you need.** The Activity Feed, the Compliance API's record of events, holds a `claude_project_document_uploaded` activity from the time of the upload. That record tells you three things about a document that is now gone:

- who uploaded it
- when the upload happened
- which project received it

The record does not include the document's name. A report built from it can say that a given person added a document to a given project at a given time, but it cannot take the title from that activity.